**Decision Guide: Which Sketch Task to Bring to Claude**

Sketch's MCP server is the link that lets Claude explore, edit and export designs made in Sketch. The Sketch listing on the Claude marketplace names several uses for it. This guide matches common situations to those uses, and every capability below is the listing's own claim.

**When code and design have drifted apart,** the relevant use is exploration. The listing says that users can explore designs and Libraries with Claude, compare code to components in Sketch and fix inconsistencies.

**When a design exists but needs more options,** the relevant use is iteration. Users can expand on existing designs with Claude, for example by trying out new directions or generating alternative flows.

**When screens are still filled with placeholders,** the relevant use is data replacement. Claude can swap placeholders for lifelike data, and the listing adds that it can even pull from real data sets.

**When assets need to be sorted or taken out of Sketch,** the relevant use is asset handling. The listing includes both organizing assets and exporting them.

**When a design needs to become code,** the relevant use is code generation. According to the listing, users can generate screens and components as code with Claude.

These five uses are not presented as a complete set, since the listing closes its list with "…and much more."